Wen, a freelance developer, swapped a client's lookup agent to the smallest Claude model on the assumption that small means quick, and then saw tasks finishing later than before. A smaller model is not automatically faster end to end. In the test from the Claude Cookbook on latency optimization for the Claude API (November 2, 2026), Haiku 5.5 at medium and high effort was the cheapest option, at about $0.002–$0.003 per task, but also the slowest. Its median (p50) task times were 7.0–9.7s and its p90 times were 22.8–33.1s, while Sonnet 5.5 had p50 times of 3.5–5.4s. The cookbook noted that smaller models wrote faster but sometimes wrote more. Wen should time complete tasks on an eval for each candidate model, treating Haiku 5.5 as the low-cost choice in that test and Sonnet 5.5 as the quicker of the two.